**Q: Can I customize how a Zoom webinar looks through the API, with things like backgrounds and name labels?**

The Zoom Meetings API calls this session branding, and `GET /webinars/{webinarId}/branding` (`getWebinarBranding`) returns it. The Zoom plugin's reference in Anthropic's knowledge-work-plugins repository lists three branding elements under that path:

- `name_tags`: POST creates a name tag and DELETE deletes one. Updating uses PATCH at `name_tags/{nameTagId}`.
- `virtual_backgrounds`: POST uploads a virtual background, PATCH sets the webinar's default one, and DELETE deletes virtual backgrounds.
- `wallpaper`: POST uploads the wallpaper and DELETE deletes it.

Uploading a wallpaper, for instance, is `POST /webinars/{webinarId}/branding/wallpaper`. Note that PATCH updates a specific item for name tags but chooses the default for virtual backgrounds.